# Diagnostic tree: a sandbox worker complains about the environment key

Use this tree for Claude Managed Agents on a self-hosted environment, when a worker inside a per-session container fails and its error asks for the environment key.

**Ruled out from the start: supplying the key.** `ANTHROPIC_ENVIRONMENT_KEY` grants access to all sessions in the environment, so injecting it would hand a single-session container far more than it should hold. The container is meant to authenticate with `ANTHROPIC_WORK_SECRET`, a credential valid for one session. Two things need checking: the version and the secret.

**Branch 1. Is the worker new enough to run on the secret alone?**

| Worker in the container | Earliest version |
|---|---|
| `ant` CLI | 1.32.0 |
| Python SDK | 1.5.0 |
| TypeScript SDK | 0.125.0 |
| Go SDK | 1.72.0 |

- Older than the listed version: upgrade the worker in the image and try again.
- At or above it: continue to branch 2.

**Branch 2. Did the secret arrive?** The answer depends on what launched the container.

- An SDK orchestrator launched it: confirm that the code copies `work.secret` from the claimed work item into `ANTHROPIC_WORK_SECRET`.
- A script spawned by `ant beta:worker poll --on-work` launched it: the CLI does not set this variable for the script. The work item arrives as JSON on stdin, and the script must extract the `secret` field and pass it in:

```bash
ANTHROPIC_WORK_SECRET="$(jq -r '.secret // empty')"
```

**While testing branch 2,** check whether the variable is empty instead of printing it, since the secret must never be logged:

```bash
[ -n "$ANTHROPIC_WORK_SECRET" ] || echo "work secret is empty" >&2
```

The extracted value goes to the sandbox serving that session and to no other.